**Collecting past event IDs from a session in Go**

A client that reconnects to a Claude Managed Agents session can gather the IDs of events that already happened so it skips duplicates later. Polling covers this need, and the Go SDK fetches further pages on its own as the loop runs. Each event exposes `ID` and `Type`, and errors must be checked through `Err()` after iteration stops. The beta method that provides this iterator is `client.Beta.Sessions.Events.ListAutoPaging`.

```go
seen := map[string]struct{}{}
iter := client.Beta.Sessions.Events.ListAutoPaging(ctx, session.ID, anthropic.BetaSessionEventListParams{})
for iter.Next() {
    seen[iter.Current().ID] = struct{}{}
}
if err := iter.Err(); err != nil {
    panic(err)
}
```